Workflows in Claude Code let a user define multistep agentic plans and run them. The feature was released on May 28, 2026 with research preview status. Another Claude Code change shipped alongside it that day: Auto mode, used for long-running tasks, was expanded so that more users had access to it.